Should a broken tool end the run, or should Claude get the chance to react? Ruby code stepping the Claude API's beta tool runner with `next_message` can do either. To abort, use `raise "Tool failed: #{block[:content]}"`, which stops the loop. To proceed, write the problem to a log and continue, leaving the handling to Claude. The signal that prompts this decision is a `:tool_result` block with `is_error` set, found in the last message of `runner.params[:messages]`.

```ruby
runner.params[:messages].last[:content].each do |block|
  if block[:type] == :tool_result && block[:is_error]
    logger.error("Tool error: #{block[:content]}")
  end
end
```